Hana, a technical writer, asks Claude in the Desktop app to wipe a scratch project, including the folder the session is working in. The delete is refused. She does want the folder gone, and she would rather not reconfigure anything for a one-time cleanup.

Claude Code treats `rm -rf` on the working directory itself as a critical-path removal. In `auto` mode, the Desktop app denies it by default on v2.1.281 and later, unless the classifier model decides it. Denials also happen in other places, such as `dontAsk` mode or a terminal prompt whose two-minute countdown ran out.

The remedy is the same wherever the removal is denied. Hana can read the whole command, check that its target is the folder she means, and run it herself in her own shell.